**Our secrets manager is the single place where keys change. Can it push them to Claude Tag, and what operations do we get?**

Yes. The Claude Tag API lets your own systems, such as a secrets manager or a pipeline, add credentials to a Claude Tag Bundle and rotate their secrets. A Bundle's credentials are what Claude uses to call outside services, like your billing API, from Slack.

You get four operations on them: add, read, update and delete. Rotation is an update that sends the new secret.

Check eligibility first. The API is in beta, its beta header is `experimental-claude-tag-2026-10-21`, and only Claude Enterprise organizations can use it. In the Python SDK, the calls live under `client.beta.organization.claude_tag.bundles.credentials`.